**Worked example: four Slack channels and Claude Tag**

A healthcare organization on the Enterprise plan has limited Claude Tag, the Claude app for Slack, to approved channels. The compliance lead asks what Claude can reach in four channels and where protected health information (PHI) must stay out. Claude's visibility matches a workspace member's.

**`#eng-platform` (public, approved, Claude added).** Claude reads and posts here. PHI must stay out.

**`#office-news` (public, not approved).** Any member can still invite `@Claude`. Claude stays silent, and an @-mention produces a notice that Claude is disabled in the channel. The channel must nonetheless be PHI-free, because Claude's keyword search covers every public channel in the connected workspace by default, not just those where it responds.

**`#budget-planning` (private).** Claude never searches private channels, and it can read this one only after someone in it sends an invitation. Once Claude has been invited, the channel joins the list of places that PHI must not enter.

**`#cardiology-patient-intake` (private).** The name matches this pattern:

```
*-patient-*
```

The Owner entered it in **Blocked channel patterns**, found under **Channels** on the **Advanced** tab of **Claude's access > Channels > Slack**. Claude won't read or respond in a matching channel even if someone invites it. Some Enterprise Grid setups are an exception, so an organization on Enterprise Grid should check whether its setup is one of them.

The lead's resulting rule: no PHI in any public channel, and none in any private channel Claude has been invited to.